For a library-catalog assistant written in Go, a developer keeps a homemade `ptr()` helper so that "not provided" and "zero" stay distinct in optional Claude API parameters.

The Anthropic Go SDK already makes that distinction. Most optional primitive request fields have the type `param.Opt[T]`, a wrapper tagged `omitzero`. An untouched field is left out of the request, and a field that was set is sent. Setting one takes a constructor: `anthropic.String(string)` for text and `anthropic.Int(int64)` for integers. A deliberate zero counts as set, so `anthropic.Int(0)` puts an explicit `0` in the request.

```go
tool := anthropic.ToolParam{
	Name:        "find_book",
	Description: anthropic.String("Looks up a book by title."),
	InputSchema: findBookSchema,
}
```

Here `findBookSchema` is the developer's own `anthropic.ToolInputSchemaParam`. `Description` is sent because the constructor set it.